`allowed_callers` is the field on Claude's web search tool that determines whether dynamic filtering (code-based trimming of search results) takes place. For `web_search_20260209` and later versions, leaving it unset gives `["code_execution_20260120"]`, meaning the search is invoked from inside code execution and results can be filtered. The value `["direct"]` has Claude call web search itself, with no filtering:

```json
{
  "type": "web_search_20260209",
  "name": "web_search",
  "allowed_callers": ["direct"]
}
```